Out of habit, the sole engineer behind a garden-design service types `docker compose up` whenever something needs starting. Today she is midway through restoring a database backup of self-hosted Claude Managed Agents on Docker Compose, and she must fix some records before any agent runs again.

At this stage only the old release's server should start, without its sandboxes. Naming the service limits the command to it:

```bash
docker compose up --build -d cma-server
```

A stack that uses `docker-compose.scale.yml` also needs its load balancer, which starts when `lb` is added to the end:

```bash
docker compose up --build -d cma-server lb
```

If her old release is earlier than 0.16.0, she uses its earlier service and command names. The rest of the stack starts later, once the records are corrected and any needed `/workspace` files are copied.